**Worked example: 737 chunks from JSON file to searchable index**

This example traces the baseline index in the Claude Cookbook's Contextual Retrieval guide (September 2024), which is written in Python. The baseline is basic RAG (Retrieval Augmented Generation), also known as "Naive RAG": split documents by heading so that a chunk carries only its subheading's content, embed each document, then retrieve by cosine similarity to answer a query. The guide's dataset of 9 codebases arrives pre-chunked by basic character splitting, so the work here starts at embedding.

```python
with open("data/codebase_chunks.json") as f:
    transformed_dataset = json.load(f)

base_db = VectorDB("base_db")
base_db.load_data(transformed_dataset)
```

`VectorDB` is the guide's in-memory vector store. On a first run, `load_data` walks through every chunk of every document, collecting the text to embed and a metadata record to store beside the embedding:

```python
texts_to_embed.append(chunk["content"])
metadata.append(
    {
        "doc_id": doc["doc_id"],
        "original_uuid": doc["original_uuid"],
        "chunk_id": chunk["chunk_id"],
        "original_index": chunk["original_index"],
        "content": chunk["content"],
    }
)
```

Two of the five fields, `doc_id` and `original_uuid`, come from the parent document. The other three, `chunk_id`, `original_index` and `content`, come from the chunk.

Next the texts are sent to Voyage AI's `voyage-2` model in batches of 128, each through `self.client.embed(batch, model="voyage-2").embeddings`. With 737 chunks, that means five full batches covering 640 chunks and a sixth batch of 97. A tqdm bar labeled "Embedding chunks" advances after each batch; in the guide's run it reached 737/737 in 42 seconds, and the method then printed `Vector database loaded and saved. Total chunks processed: 737`.